**I'm new to the Clinical Trial Forecast skill and trying to follow where the data goes. When Claude boils a trial down into its summary, which files is it supposed to read?**

The `trial_checklist_condense` prompt in Anthropic's Clinical Trial Forecast skill names two inputs. Claude is told to read every file under `analyses/{{nct}}/items/` and the registry summary in `trials/{{nct}}.json`, where `{{nct}}` is the placeholder for the trial's NCT id.

The items folder holds one JSON file per answered item. Each one contains the question, a structured answer, `answer_markdown`, a confidence, sources and gaps. From the registry summary, the prompt points to the classification and the `index_row`. Claude writes the trial's analysis document and card from these files.